**Q: What file format for the CA upload on a Claude Enterprise MCP tunnel? Is a bundle OK?**

No bundle. The file for your own certificate authority (CA) must contain exactly one certificate, it must be PEM-encoded, and it can be at most 8 kB. A file that concatenates several certificates doesn't fit the one-certificate requirement, and a certificate in another encoding doesn't fit the PEM requirement.

The single certificate in that file should be the private, self-signed root that you dedicate to the MCP tunnel. If your tooling exports a full chain by default, export only that root as PEM and confirm that the result is no larger than 8 kB.